The Small Business plugin's `lead-triage` skill, from Anthropic, pulls HubSpot contacts whose `lifecyclestage` is `Lead` or `MQL` and whose `hs_lead_status` is not `Unqualified`, then scores them. An approval gate in the skill tells Claude never to change a lead's lifecycle stage and never to mark a lead Unqualified. The one exception is when the business owner explicitly asks for that change.